**Q: What is makebox-pinterest-manager?**

It is the Pinterest content manager included in MakeBox for Pinterest, a plugin listed in the Claude marketplace, and it is meant for the user's own Pinterest accounts. Its described work runs across much of what the plugin does: `makebox-pinterest-manager` writes Pins from real facts, plans content calendars, publishes and schedules each Pin that the user has approved, organizes boards and reads analytics. Two conditions in that description are worth keeping in mind. The accounts are the user's own, and publishing or scheduling applies to approved Pins.